**Q: We gave our Claude support assistant a persona at the start of the chat. That's one-and-done, surely? No need to think about it again in long conversations?**

Long conversations are exactly where it deserves attention. Among the guardrails Anthropic recommends for Claude support chatbots is increasing output consistency, and its goal is to prevent Claude from changing style or going out of character, even during long, complex interactions.

So the target has two parts: the style stays the same, and the character stays the same. For an assistant like Eva, the Acme Insurance Company bot in Anthropic's example built on `claude-opus-5-6`, that means sounding like Eva at the end of a drawn-out coverage discussion as well as in the greeting.